**So I've got a photo and a short instruction going to Claude together, and I'd love one token number for both. How do I lay that out in Python?**

Make the user message's `content` a list with two blocks, an image block and a text block. The image needs a `base64` source, and `image_data` must be the base64-encoded image as a UTF-8 string:

```python
import base64
import httpx2

image_url = "https://platform.claude.com/docs/images/vision-example.jpg"
image_media_type = "image/jpeg"
image_data = base64.standard_b64encode(httpx2.get(image_url).content).decode("utf-8")

client = anthropic.Anthropic()

response = client.messages.count_tokens(
    model="claude-opus-5-6",
    messages=[
        {
            "role": "user",
            "content": [
                {
                    "type": "image",
                    "source": {
                        "type": "base64",
                        "media_type": image_media_type,
                        "data": image_data,
                    },
                },
                {"type": "text", "text": "Describe this image"},
            ],
        }
    ],
)
print(response.json())
```

With Anthropic's `image/jpeg` sample on `claude-opus-5-6`, the result is `{ "input_tokens": 1028 }`. The code downloads and encodes the picture itself because the token counting endpoint rejects `url` and `file` sources.